**Q:** Clicked **Allow for this task** on a design. Claude still prompts whenever it uses a logo from my project folder. Bug? Claude Desktop on 3P, 20.3155.0.

**A:** That is expected on your version. **Allow for this task** stops Claude from asking again in a task for the same kind of change to your designs and decks, but before Claude Desktop 20.10192.0, Claude asks about every change that uses a file from outside the task's outputs folder, even after you choose it. Your logo is outside that folder.

Updating to 20.10192.0 extends the choice for saves to connected folders whose files Claude can read without asking. Uploads change later: in versions before 20.12914.0, Claude asks before each upload of a file from outside the task's outputs folder.